`SubscriptionsListenRequest` is the JSON-RPC request that a Model Context Protocol (MCP) client sends, in version 2026-07-28, to open a long-lived notification channel. It has four required fields. `jsonrpc` is the literal `"2.0"`, `id` is a `RequestId`, `method` is the literal `"subscriptions/listen"`, and `params` is a `SubscriptionsListenRequestParams` object.

```ts
interface SubscriptionsListenRequest {
  jsonrpc: "2.0";
  id: RequestId;
  method: "subscriptions/listen";
  params: SubscriptionsListenRequestParams;
}
```